A concert-ticket watcher needs Claude to read seat availability from a venue's site. The seat list is drawn by JavaScript after the page loads, and it shows up only once a date has been picked from a form.

Claude Platform's web fetch tool is the wrong fit here, because it currently does not support websites that are dynamically rendered with JavaScript. For pages that need a real browser, whether for JavaScript rendering, clicking or filling in forms, the browser use tool is the one to consider.

The two tools divide the work differently. Web fetch is a server tool, so the API retrieves the content itself. Browser use is a client tool: the developer's application drives the browser and returns page text or screenshots to Claude as tool results. The ticket watcher would operate the browser, including the date form, and send back what the page then shows.